A robotics lab's calibration plugin comes from a repository where one contributor added `Read.md` and another added `read.md`. The version's scan ended `errored` with `scan_invalid_archive`, and the developer prepared a cleaned-up upload to replace it.

Because this plugin lives in a marketplace synchronized from Git, the repair belongs in the repository. Paths that differ only in letter case are one cause of that scan error, so one of the two files gets renamed there. The next synchronization then stores the new version.

The Claude Platform Plugins API cannot start a synchronization. If the lab does not want to wait for the next one, someone who manages the marketplace can start it in claude.ai. Any other change to a Git-synchronized plugin takes the same route through the repository.